**Handing back a Windows laptop tomorrow. How do I remove my `ant` CLI sign-in for the Claude API from PowerShell?**

Open a new PowerShell window and run:

```powershell
$env:ANTHROPIC_BASE_URL = $null; ant auth logout
```

`ant auth logout` deletes the active profile's tokens, and adding `--all` deletes every profile. From `ant` 2.9.0 it also revokes the tokens, at the profile's saved `base_url` or, failing that, at `ANTHROPIC_BASE_URL`. A proxy or gateway named in that variable would therefore receive your tokens, which is why you clear it first. The new window matters because the assignment clears the variable for that window. PowerShell has no `env` command; in shells that do, the safe form is `env -u ANTHROPIC_BASE_URL ant auth logout`.